Tomás built a Q&A tool over legal memos and grades it with exact string matching. Good answers keep failing because they use a bulleted list or add an example. The model-as-judge evaluation in the Claude Cookbook guide "Retrieval augmented generation" (July 2, 2024) handles this case. A judge model compares the system's Generated Answer with a reference Correct Answer on meaning. In the recorded run, with Claude 3.5 Sonnet as judge, an answer was marked correct when it preserved the core substance of the reference. Different wording, different formatting and additional detail were all accepted. Two conditions still applied: nothing could contradict the reference, and no critical information could be missing. One answer, for instance, presented the same two points in bullet form and still received `<is_correct>true</is_correct>`.